`new ExampleBrowser()` creates a provider's browser driver in TypeScript, where `ExampleBrowser` is a made-up stand-in for a real provider's class. With the beta browser toolset in Anthropic's TypeScript SDK, the instance is passed to `toolRunner` in `tools`, the runner is iterated with `for await`, and a `finally` clause closes the driver.

```typescript
import Anthropic from "@anthropic-ai/sdk";
import { ExampleBrowser } from "example-browser-provider"; // made-up provider

const client = new Anthropic();
const browser = new ExampleBrowser();
try {
  const runner = client.beta.messages.toolRunner({
    model: "claude-opus-5-6",
    max_tokens: 1024,
    tools: [browser],
    messages: [{ role: "user", content: "Open example.com and tell me its heading." }]
  });
  for await (const message of runner) {
    console.log(message);
  }
} finally {
  await browser.close();
}
```